**Q: Our team has a lot of unwritten know-how, and I'd love Claude to just pick it up. Does the advanced Claude Code workshop cover anything like that?**

It does, in the topic called "Context that compounds," which is the context-engineering part of Anthropic's "Claude Code: Advanced" workshop. Skills are the feature it teaches for your case: Anthropic says they turn a team's tribal knowledge into "something Claude just knows." The same topic covers two more things. One is doing CLAUDE.md right, including nested, per-directory memory. The other is Plan Mode, which the workshop presents as the tool for high-stakes changes.